**Q: My school doesn't use Illustrative Mathematics. Could its vocabulary still turn up in the tiered math materials from `k12-lesson-differentiation`?**

The skill forbids it. Anthropic's `k12-lesson-differentiation` skill has a curriculum-terminology check: a teacher who has not confirmed Illustrative Mathematics (IM) must not receive IM-specific terminology in any tier document, the teacher plan or chat. Before proceeding, Claude is told to scan its working notes, verify zero mentions of these terms and remove any that remain:

- "Illustrative Mathematics"
- "IM"
- any MLR name (MLR 1–8)
- "Compare and Connect"
- "Stronger and Clearer Each Time"
- any IM lesson or activity title

The Copyright guardrail in the skill's SKILL.md states the same rule.